**Troubleshooting: network failures reach the wrong branch in TypeScript**

*Symptom.* An application on the Claude API TypeScript SDK has a branch for connection failures, but it never runs. Dropped connections land in the generic branch.

```typescript
if (err instanceof Anthropic.APIError) {
  // generic handling
} else if (err instanceof Anthropic.APIConnectionError) {
  // never reached
}
```

*Cause.* In the TypeScript SDK, `APIConnectionError` is a subclass of `APIError`, so the first `instanceof` test is already true for a network failure.

The mistake can come from copying the Python SDK's order. Python's chain around `client.messages.create(...)` goes `anthropic.NotFoundError` (404, such as a bad model ID), `anthropic.RateLimitError` (429, back off and retry), `anthropic.APIStatusError` (other non-2xx responses, with `e.status_code` and `e.message`) and finally `anthropic.APIConnectionError` (no response received). TypeScript has no `APIStatusError`, and substituting `APIError` in that third position hides the network branch.

*Fix.* Test the connection class before the base class:

```typescript
if (err instanceof Anthropic.NotFoundError) {
  // 404
} else if (err instanceof Anthropic.RateLimitError) {
  // 429: back off and retry
} else if (err instanceof Anthropic.APIConnectionError) {
  // network failure
} else if (err instanceof Anthropic.APIError) {
  // everything else
}
```

*General rule.* Handlers run from the most specific subclass to the base class, keeping retryable errors (429, 500 and above, network) apart from non-retryable 4xx errors. This chain shape holds for every Claude API SDK other than Go and Rust.